**I've always written my own history-trimming code for long agent runs. Do I need that with Claude Managed Agents, or does the conversation just stop once the context fills up?**

The platform handles this case for you. Managed Agents sessions come with context compaction built in: when a session approaches the maximum context, the API automatically condenses the session history so that the interaction can keep going. A session here means a stateful interaction with an agent, running inside an environment and producing an event stream.

The trigger is getting close to the context limit, and the API performs the condensing itself. Compaction is one of three built-in session features, alongside prompt caching of repeated historical tokens and extended thinking, which is on by default.